**"Which model wrote this reply?" in a streaming application**

An application that displays or records the model behind each reply cannot simply assume the model stayed the same when fallback is in play. During a streamed Claude API response, another model may take over. The application can still learn which model answered, so the label or record can reflect the real one. The setup where this applies is streaming with server-side fallback, in which the change to another model happens on the server.